**Q: How do I block web fetches for a site plus its subdomains in Claude Code? And for every port?**

Use a `WebFetch(domain:…)` rule with a leading dot or a port wildcard. Claude Code 2.1.359 (January 5, 2027) changed how these rules are read in `permissions.deny` and `permissions.ask`. A host written as `.example.com` began meaning the site and its subdomains, and `example.com:*` began meaning every port.

The two rules look like this:

```
WebFetch(domain:.example.com)
WebFetch(domain:example.com:*)
```

Put a rule in `permissions.deny` to refuse the fetch, or in `permissions.ask` to be asked first. The 2.1.359 change named only those two lists, deny and ask.